**Deliverables from `/written-consent`?**

Step 5, the output step of the `/written-consent` skill in the corporate-legal plugin of Anthropic's claude-for-legal repository, produces four items. The first is the consent draft itself, complete and ready to review and circulate. The second is a signatory checklist. The third is a set of review prompts to check before the consent is circulated. The fourth is a pre-execution note, which is prepended to the draft as a separate note and stripped out before the consent is signed.